Tournament Bracket Maker is a plugin listed in the Claude marketplace on claude.com, at https://claude.com/marketplace/plugins/tournament-bracket-maker. Its listing describes a simple exchange: the user gives Claude the teams or players, and gets back a tournament bracket to print. The listing page carries an "Add to Claude" link for the plugin.